**One key moves, one scope changes**

Leaving a 1.x release of the MCP tunnel Helm chart touches both a file and a Console setting. MCP tunnels are in research preview on Claude Platform. On the Console side, the federation rule that carried `org:manage_tunnels` must be updated to `workspace:manage_tunnels`. On the file side, edit `values.yaml` ahead of the upgrade so that `api.wif.tunnelId` is gone and its `tnl_...` value sits under `tunnel.id`. These two edits make up the move to chart 2.0.0.